A custom skill for Claude lives in a folder, and that folder's name has to appear, identically, in the frontmatter of the skill's `SKILL.md` file. A folder called `brand-guidelines/` therefore pairs with the line `name: brand-guidelines`. Capital letters, spaces, and underscores are not allowed in this value, because only lowercase letters, numbers, and hyphens are permitted, with a ceiling of 64 characters. These rules belong to the required frontmatter field `name`.

```text
brand-guidelines/
└── SKILL.md    # frontmatter contains name: brand-guidelines
```